**Q: My understanding is that the Cognee Memory plugin can write my standup update, but it's only supposed to do so when I ask. Correct?**

That's correct. The cognee-standup component of the Cognee Memory plugin for Claude Code builds a standup or status update, and its description says to use it only when the user explicitly asks for one. The material comes from the coding-agent sessions that Cognee recorded. It draws on prompts, tool calls, edited files and what was left open, and it organizes the update per project. If you worked on two projects, the update is broken out by project.